"The parts don't sum to the total, so is the table wrong?" asks an analyst reviewing speed work on an insurance quote explainer that calls the Claude API. Three changes were kept, and their individual contributions do not match the overall drop in wait time.

The table can be correct. In a measured latency search, where many changes are compared on an eval, a kept change's share has a specific definition: how the chosen setup's seconds, quality and cost per task move when that change alone is taken out and the others stay on. Changes interact, so the shares need not add up to the whole gain. The analyst should read each share as an answer to one question, namely what the quote explainer would lose or regain without this change, and should read it on all three measures rather than on seconds only.